**Profiling Claude API spend from source code**

The Usage and Cost Analytics API is Anthropic's reporting interface for an organization's token and dollar figures. Those reports are not always available: a team may hold no credential for them, or its traffic may run on a cloud platform that they do not cover. In either case the cost profile of a Claude API application can be estimated by reading the code that builds its requests. The same reading pays off for teams that do have the reports, because totals cannot show how a request is structured.

The input side is a natural place to begin. The prefix is the material at the front of each request, namely the system prompt and the tool schemas. A reader measures how large both are and looks for dynamic values, such as a timestamp or a request ID, that get interpolated into them.

Tool schemas deserve a count of their own. Two questions apply: how many tokens the schemas take up, and whether each request needs the full set of tools that the code attaches to it.

Bulk content comes next. Some applications inline a manual or a body of documentation into every call. Others pass images, PDFs or large files into the context at full size. Both habits are visible in the request-building code, and both belong in the profile.

Prompt caching completes the input picture. The code shows whether any `cache_control` breakpoints (the markers that request caching) are already in place. The usage fields `cache_read_input_tokens` and `cache_creation_input_tokens` show what caching does in practice, so the profile records the breakpoints and the observed values together.